Ownership of the agent loop separates two ways of running tools for Claude from an Anthropic SDK. In one, the developer sends Messages API requests and SDK code takes over the loop of tool calls and results; that code is the tool runner. In the other, a Managed Agents session runs the loop, and the SDK side only executes the developer's tools when the session makes custom tool calls. That second helper, offered in Python, TypeScript and Go, is called the session tool runner. Beta status applies in each case.